An IT administrator at a game studio is about to let laptops update Claude Desktop. Developers there use SSH remote sessions, in which the Claude Code engine runs on Linux build machines. Over the years, people have left folder-setup automation on those machines, and nobody remembers what all of it does.

She should review those machines before the rollout. From Claude Desktop 18.57950.1, starting a remote session on a Linux host with **Worktree** turned on by default runs the host's `WorktreeCreate` hook, which creates the folder that the session works in. That hook runs as the SSH user and outside the sandbox, so the sandbox doesn't contain its commands.

The time to check the hooks on each host is before devices update to 18.57950.1 or later, because the hook runs by default once they do.